Stage 1 of the Claude Security plugin's attack-surface-analysis pipeline, Default Attack Surface Reduction, gates what the default configuration reaches. It does not produce the reachability inventory. That job is assigned to stage 2, which builds a configuration-independent map of code reachable pre-authentication, 0-click (with no victim action), or before a required protocol state transition. The map includes code that is used, intended and cannot be gated.